An operations dashboard at a ferry company has a tile for each time the support script logs a crew member out of Claude everywhere. The developer wants the tile to say how much was ended and to turn amber when an attempt broke off midway. The downloaded audit log shows nothing for broken attempts.

The Activity Feed covers both needs, provided the Claude Enterprise organization has the Compliance API. An Admin API member sign-out, which is in beta, appears there as `org_user_trusted_devices_revoked`, with counts of the trusted devices and sessions that the request ended. Trusted devices are browsers, computers or phones that the person registered for sensitive actions.

A request that stops partway also shows up in the Activity Feed, with `completed` set to `false`, while the audit log omits it. The tile can turn amber on that value and prompt support to resend the sign-out, which is safe to retry.